**`foreign_prefix` and conversation length**

`foreign_prefix` (kind `unrelated`) says that a block from a different conversation was replayed to the Claude API. Preserved thinking ties each `thinking` block's signature to the conversation that produced it, so the stray block does not match. This label shows up on long conversations. A short conversation with the same bug reports the ordinary kind `multiple` with pattern `system_and_tools_changed`. Inspect session keys and multiplexed stores, and correct the session keying.